Web search in Claude launched in the United States in March 2025. As of April 15, 2025, Anthropic said it was also available in Brazil and Japan and was automatically enabled for paid plans in these regions. Organizations had an extra condition: Claude for Work administrators had to enable web search for their organization in settings.